**Three combination rules for the settings of self-hosted Claude Managed Agents**

Some settings of a self-hosted Claude Managed Agents server are valid alone and wrong in company. Three groups follow such rules.

**All behind one switch.** The egress gateway is what lets the server accept `environment_variable` vault credentials. `egress.gateway_enabled` controls it and is `false` by default. While it is off, no other egress gateway setting may be present, or the server doesn't start. Once it is `true`, three settings are required: `egress.gateway_key_file`, `egress.ca_cert_file`, and `egress.gateway_proxy_address`. Turning the gateway off therefore means removing its other settings too.

**No switch, and exactly one key.** Agent identity, which issues signed agent tokens, works the opposite way. A single setting from its group turns it on, even `agent_identity.jwks_uri` or `agent_identity.token_lifetime`. From that point the server needs `agent_identity.issuer`, the `https://` URL placed in each token's `iss` claim. It also needs one place for the signing key, neither zero nor two. `agent_identity.key_file` gives the path of the PEM private key. `agent_identity.key_secret` gives the name of the secret that holds it in your secret manager, with `secret_store.prefix` left off. `kms_key` is the third choice.

**One form per host.** Each MCP server host in `mcp.allowed_hostnames` appears either bare, which allows all its ports, or as `host:port` entries that allow one port each. A list with both `tools.example.com` and `tools.example.com:8443` stops the server from starting.

After an edit on Docker Compose, run `docker compose restart cma-server`, then confirm that `docker compose ps cma-server` shows `healthy`. The restart command succeeds even when the server can't start.